The computer use tool's scroll action accepts two things: a direction and an amount. Four directions are supported, namely up, down, left, and right. Claude calls the action while controlling a desktop through screenshots, mouse, and keyboard, and your application carries it out in the environment you run. Scrolling does not take effect in every application. Where it has no result, keyboard alternatives can help, and Page Down is one such key.